**Q: I'm building my first Zoom Cobrowse integration. Who kicks off a session, the support agent or the customer?**

The customer does. The zoom-cobrowse-sdk skill, part of the partner-built Zoom plugin in Anthropic's `anthropics/knowledge-work-plugins` GitHub repository, describes customer first, agent second as the most common production flow for the Zoom Cobrowse SDK. The customer is the person sharing their browser session and has `role_type=1`. On that side three things happen. Your backend creates or records the session, the backend returns a customer JWT (a signed JSON Web Token), and the customer SDK starts and receives a PIN. Only after that does the agent come in. The skill notes that most teams implement this flow first and that it is what users usually expect to see in demos.